**What to call the answer typed during a sign-off**

While drafting an internal glossary, a developer of a museum audio-guide app gets stuck. When she marked a security check in claude.ai, the screen asked her something and she typed a reply. What is that reply, and will every teammate be asked?

On the Security posture page, marking how the organization stands on a security control is called attesting. The page can ask a question at that moment, and the written answer saved with the attestation is its comment. Anthropic stores the comment as one part of the attestation, and fields such as the value and time form the other.

Her glossary should say that the page *can* ask. If an organization cannot save comments, which some data-handling settings cause, the page displays no comment box and asks for no answer.